The parameters `temperature`, `top_p` and `top_k` can cause Messages API failures even on API versions earlier than `2026-10-21`. On those versions, Claude 4.7 and later models and Claude Mythos Preview can return a 400 error when a request includes any of them. Omitting all three and guiding Claude by prompting is the recommended approach.